**`HookMatcher` without a matcher for `SubagentStop` (Claude Agent SDK, Python)**

`HookMatcher` is the Python class that attaches callbacks to a hook event in the Claude Agent SDK. Its `matcher` argument, a pattern tested against the event's target, is optional, so a hook that tracks finishing subagents can be registered under `SubagentStop` with only `hooks`. A callback that does nothing but log returns an empty object, `{}`. The TypeScript equivalent is `hooks: { SubagentStop: [{ hooks: [subagentTracker] }] }`.

```python
async def subagent_tracker(input_data, tool_use_id, context):
    print(f"[SUBAGENT] Completed: {input_data['agent_id']}")
    return {}


options = ClaudeAgentOptions(
    hooks={"SubagentStop": [HookMatcher(hooks=[subagent_tracker])]}
)
```